**Q: I'm reading through Anthropic's employment-legal plugin. How does the termination-review skill know whether the person using it is a lawyer before it says a firing can go ahead?**

It looks this up in the plugin's configuration. The termination-review skill, part of the employment-legal plugin in the claude-for-legal GitHub repository, has a step called the consequential-action gate. Before producing a "Go" recommendation or a term-day checklist marked ready, the skill instructs Claude to read the `## Who's using this` section of this file:

```
~/.claude/plugins/config/claude-for-legal/employment-legal/CLAUDE.md
```

That section records the user's Role. If the Role is **Non-lawyer**, the gate applies, and the skill has Claude ask whether an attorney has reviewed the termination before any clearance is given.